# Review comments on a runbook for an API-triggered scheduled task

A teammate drafted a runbook for a Claude Code cloud scheduled task, a saved prompt that runs in the cloud. This one has an API trigger, meaning an HTTP POST with a bearer token to the task's own endpoint starts it. The feature is in research preview, so its API surface may change. The draft included these lines:

```text
1. Replace "routine" everywhere in our integration; the feature is now "scheduled tasks".
2. On "The last run failed.", open the run's session and read the log.
3. On "The last run didn't start because some of its settings weren't accepted.",
   fix the field highlighted in the Edit dialog.
```

**Line 1: don't rename API identifiers.** The product name changed, but the API still uses the earlier one. It remains in the `/fire` endpoint path, the beta header, the response `type`, and the `<routine-fire-payload>` tag. The reference page is still called "Trigger a routine through the API". Limit the renaming to our own prose.

**Line 2: there is nothing to open.** A run marked "The last run failed." under **History** has no session. The step should say to click **Run now** or wait for the next run. Add "The last run didn't start because of a problem that's usually temporary." to this step, since the response is identical.

**Line 3: no field is highlighted.** The dialog reached through **Edit**, in the menu next to the task's name on its detail page, doesn't mark the rejected setting. The on-call person has to check each one, including the task's name, prompt, model, repositories, environment, connectors, and triggers.